**Q: The Zoom Video SDK script loads fine for some of our users and flakes out for others. Should I just host the file myself?**

Try allowlisting first. Some networks and ad blockers can block `source.zoom.us`, the CDN domain for the Zoom Video SDK for Web. The `video-sdk/web` skill in the Zoom plugin for Claude advises allowlisting that domain in your environment as the first step. It says to consider a mirror or self-hosted fallback only if that is permitted for your use case and you can keep versions in sync. Under those conditions, download the file and load the local copy:

```bash
curl "https://source.zoom.us/videosdk/zoom-video-2.3.12.min.js" -o public/js/zoom-video-sdk.min.js
```

```html
<script src="js/zoom-video-sdk.min.js"></script>
```